**One-to-one DMs to Claude Tag without a connected Claude account**

A one-to-one direct message (DM) to Claude Tag (Claude in Slack, for Team and Enterprise plans) is also open, for a limited time, to people who haven't connected a Claude account. Slack guests are excluded. The organization pays for the work. Such a DM runs as Claude Tag itself and has no personal connectors. Its access comes from access bundles, the sets of connections, repositories, domains and plugins an organization configures: it gets the bundles that a channel the person created in that workspace would get.